Two new engineers start on Monday, and Gustavo, the team's most experienced Claude Code user, has been asked to write down how he works with it. He has an empty document open and is trying to remember his own habits.

Claude Code 2.1.101 (April 10, 2026) added a command for this task. `/team-onboarding` generated a teammate ramp-up guide, a document to help a colleague get started. The guide was built from the user's local Claude Code usage, so its material came from how Gustavo had actually been using the tool.

He ran it inside a Claude Code session on his own machine:

```
/team-onboarding
```

Since the guide drew on local usage, Gustavo was a better person to run the command than a manager who had barely opened Claude Code.